# Three ways a federation issuer supplies signing keys

A federation issuer is an external OIDC identity provider whose JSON Web Tokens (JWTs) an Anthropic organization trusts. In the Anthropic Terraform provider, the `anthropic_federation_issuer` data source exposes a `jwks` attribute (JWKS means JSON Web Key Set) that describes how signing keys are obtained for signature verification. Its nested blocks cover three approaches.

| Block | Distinguishing attribute | Meaning | Has `ca_cert_pem`? |
|---|---|---|---|
| `jwks.discovery` | `discovery_base` | Set when the discovery URL differs from `issuer_url` | Yes |
| `jwks.explicit_url` | `url` | The JWKS endpoint | Yes |
| `jwks.inline` | `keys` | Inline JWK objects, as a String | No |

The `discovery` and `explicit_url` blocks share `ca_cert_pem`. It holds an optional custom certificate authority, in PEM format, that is used for TLS verification of the JWKS fetch. The `inline` block lists only `keys`, because the key objects are carried in the attribute itself.

Polling separates the approaches too. The data source's `poll_status` attribute shows the live state of Anthropic's JWKS polling for the issuer. Inline-key issuers involve no polling, so `poll_status` is typically null for them. A null value does not prove that an issuer uses inline keys, since it also typically appears when the status is temporarily unavailable or polling has yet to begin. The attribute is populated whether the issuer is retrieved singly or in a list response, and archived issuers are included.